**Running out of example ideas**

Kwame is a data engineer testing a Claude prompt that writes small pieces of AWS code. He typed out two sample requests from memory, then ran dry. He wonders whether he has to invent every example himself.

He does not. The Claude Academy course "Claude with Amazon Bedrock" gives two ways to create an evaluation dataset, the set of test inputs that get combined with a prompt and sent to Claude. One is to write the test cases manually, by hand, as Kwame began doing. The other is to generate them automatically with Claude. For the automatic route, the course writes a Python function, `generate_dataset()`, that asks Claude for AWS-related tasks needing Python, JSON, or Regex solutions and parses the reply as JSON. It also suggests a faster model like Haiku for that generation work.